# Briefing: what survives a failed dashboard run in Claude for Manufacturing

The live-dashboard rules of the Claude for Manufacturing plugin arrange tool calls so that a failure costs as little as possible, and they specify what the user is told.

**When the publish fails.** For a dashboard that already exists, the skill calls `read` on it, runs `query` for the history, stores this run's records with `set`, and only then computes and publishes. A publish failure at the end loses no history, because the records are already saved and the next run renders them. The first run is the exception: it must publish before it can `batch` records against the new URL, since the database is part of the artifact.

**When the record write fails.** A successful publish followed by a failed write leaves a current page with incomplete history. The skill says so:

> *"Updated the dashboard; the record for 2026-08-31 was not stored, so the trend will show a gap for that day until this day is re-run."*

**When the run falls back.** If the publish tools are unavailable or a call fails, the page is offered in the conversation. Its header reads *Generated [timestamp] · data as of [timestamp]*. A published page instead reads *Updated [timestamp] · data as of [timestamp]*, where the first clock is this run's publish time and the second is the newest source under the numbers.

**In every case.** The reply displays the run's records whether or not they were stored. That lets a reader check the numbers and lets a fallback run show what it would have written. The format is the summary table defined in `replies.md`, with the key and `data_complete` under those names. A raw YAML block is never used.